**Setup commands that Claude skipped**

Jonas listed install commands under a bare "Setup" heading in his repository's `CLAUDE.md` and expected them to run at the start of every Slack session. Later a build failed because the SDK was missing, even though Claude had installed it in yesterday's thread.

Two Claude Tag behaviors explain this. Claude follows `CLAUDE.md` as guidance when it starts work that needs it, not as an unconditional setup step. And the sandbox, the isolated space each session runs in, is fresh every time, so yesterday's install is gone.

Jonas should write each install as a precondition of the work it supports:

```
Install the SDK before building or running tests.
```

Worded this way, with the command beside it, Claude runs the install when a task touches that code. The install repeats each time Claude works in the repository.